Handling workspaces and Developer API keys from code is a Claude Console organization task, since that is where developers build with the Claude API. Handling groups from code is a Claude Enterprise task, for companies whose people use Claude apps. Member management arises in either setting. All of these jobs go through a single interface, the Admin API, and what it manages follows from the type of organization involved.